**If I explicitly approve it, a Claude for Manufacturing skill can run some other Infor M3 transaction for me, right?**

No. Approval does not change this rule. The plugin's ERP connector file applies the same write guard to Infor M3 as to NetSuite, the one described in `approval-gates.md`, and states that no skill calls any M3 transaction outside the file's record-by-record table, approval or not. That table lists the only M3 calls a skill may make, among them `MMS200MI_SearchItem` for the part master and `PPS200MI_LstLine` for purchase orders. A request for a write gets a draft of the change for a person to make in M3.